To see which text-anchored comments on a Confluence page are `open`, `resolved` or `dangling`, pass one of those values as `resolution-status` to `GET /api/v2/pages/{id}/inline-comments`. The broader collection lives at `GET/POST /api/v2/inline-comments`. A POST there carries `textSelection`, `textSelectionMatchCount` and `textSelectionMatchIndex`, grouped under the key `inlineCommentProperties`. Both endpoints appear in the Confluence Cloud REST API reference of the confluence-api skill, which Anthropic publishes in its claude-tag-plugins repository.

```
GET /api/v2/pages/{id}/inline-comments?resolution-status=open
```